Claude Campus Ambassadors is an Anthropic program in which students lead student-driven AI initiatives on their own campuses. Anthropic runs the program itself, and an external agency provides programmatic support. Depending on their level of study, the selected students, called ambassadors, lead clubs for AI builders, discussion groups on AI and society, or workshops for fellow researchers.